Who has signed a document that is out, who has yet to sign, in what order, and which documents have stalled? These per-recipient questions are answered by a single skill in the PandaDoc plugin listed in the Claude marketplace. If the user asks for it, the same skill will also remind signers or fix them. The listing names this skill `pandadoc-engagement-tracker`.